Client toolset entries (`computer_toolset_20260801` and `browser_toolset_20260801`) in the Claude Messages API don't support several options, and each one triggers an `invalid_request_error`:

- `strict: true`
- `input_examples`
- a code execution caller in `allowed_callers`, so programmatic tool calling is unavailable
- a `tool_choice` of type `tool` that names the toolset or one of its members

The `tool_choice` types `auto`, `any` and `none` are the ones to use.